**Q: I want a solid light-blue fill on my table's header cells, so `ShadingType.SOLID` is the one to pick in `docx`, isn't it?**

It isn't, despite the name. The `docx-js.md` tutorial in the resume-generator demo of anthropics/claude-agent-sdk-demos says never to use `ShadingType.SOLID` for table cell shading because it causes a black background. Its rule is to always use `ShadingType.CLEAR`, with the color given in `fill`. A header cell's shading then looks like this:

```javascript
new TableCell({
  width: { size: 4680, type: WidthType.DXA },
  shading: { fill: "D5E8F0", type: ShadingType.CLEAR },
  children: [new Paragraph({
    children: [new TextRun({ text: "Header", bold: true, size: 22 })]
  })]
})
```

If cells in your generated file show up black in Word, check the `type` value in `shading`.